Service changes and deprecation is the sixth category in the SaaS overlay of saas-msa-review, a skill in Anthropic's commercial-legal plugin (claude-for-legal repository). Claude checks three elements against the team's playbook. Material adverse changes may carry a right to terminate on material degradation, be notice-only, or be unrestricted. The deprecation notice period is checked for features the team relies on. Feature parity on replacement covers whether the replacement sits in the same price tier or a higher tier.